Two colleagues in an acquirer's legal department disagree about a pair of findings. One is open source code in the target's product that needs fixing; the other is a document that simply matches what the seller represented. If their house severity scheme is red/yellow/green, the diligence-issue-extraction skill in Anthropic's claude-for-legal corporate-legal plugin separates the two. 🟡 Yellow covers issues that need attention but are solvable: a consent that is required but likely obtainable, open source requiring remediation, or employment classification risk (contractors who look like employees). 🟢 Green means noted for file, consistent with the reps (the representations), and no action needed beyond the rep. The open source problem is Yellow, and the matching document is Green.